# Three layers of meaning in a Claude API error

Every error from the Claude API is JSON, and it can be read from coarse to fine: HTTP status, error type, and error code.

```json
{
  "type": "error",
  "error": {
    "type": "not_found_error",
    "message": "The requested resource could not be found."
  },
  "request_id": "req_011CSHoEeqs5C35K2UUqR7Fy"
}
```

The top-level `error` object never lacks `type` and `message`, and `request_id` supports tracking and debugging. The API versioning policy allows these values to expand and new `type` values to appear.

The finest layer is optional. Where one `type` has several causes, `error.details.error_code` may name the particular one; `ErrorDetails` in the API reference lists them all. More codes can be added, so a missing or unfamiliar code is handled by `type` or status.

Oversized requests illustrate the status and type layers. The first-party Claude API accepts up to 128 MB on the Messages API, 128 MB on the Token Counting API, 256 MB on the Batch API, and 500 MB on the Files API. Anything larger gets status 413 with type `request_too_large`, which Cloudflare returns before the API servers see the request.

SDKs turn the status layer into classes. In C#, the `Anthropic.Exceptions` namespace holds these:

| Status | C# exception |
| --- | --- |
| 400 | `AnthropicBadRequestException` |
| 401 | `AnthropicUnauthorizedException` |
| 403 | `AnthropicForbiddenException` |
| 404 | `AnthropicNotFoundException` |
| 409 | `AnthropicConflictException` |
| 413 | `AnthropicContentTooLargeException` |
| 422 | `AnthropicUnprocessableEntityException` |
| 429 | `AnthropicRateLimitException` |
| 504 | `AnthropicGatewayTimeoutException` |
| 529 | `AnthropicOverloadedException` |

`Anthropic4xxException` spans every 4xx and `Anthropic5xxException` every 5xx. A 402 has no dedicated class, so C# code catches `Anthropic4xxException` and compares `StatusCode`.